Marek, a platform engineer at a logistics firm, has a Claude Managed Agents agent that compiles daily order reports. He wants to run it from Terraform, and he has the agent's ID, but he is unsure where in the configuration that ID belongs.

In the Anthropic Terraform provider (public beta), the `anthropic_beta_deployment` resource describes a deployment, which is a configured instance of an agent. Its required `agent` argument nests a second, also required, object named `agent`. The inner object holds `id`, a string with the agent's ID, and `version`, a number naming the version to deploy:

```terraform
agent = { agent = { id = "agent_011CZkYpogX7uDKUyvBTophP" } }
```

So Marek writes the word `agent` twice, once as the argument and once as the object inside it. The agent he points to must exist and must not be archived.